**Am I right that the Brand Tone Skills - Automations.app plugin can take a single approved message and rework it for email, social and so on?**

Yes. That job belongs to the brand-voice-channel-adaptation skill. Its listing in the Claude marketplace says that it adapts one approved message into consistent variants for five channels: website, email, social, in-app and sales. Each variant gets a structure and tone appropriate to its channel while staying consistent with the others. The listing recommends brand-voice-channel-adaptation for coordinated campaigns or editorial rollout. The skill is part of Brand Tone Skills - Automations.app, a plugin made up of 12 independent AI agent skills.